`x-amzn-requestid` is a response header that Claude Platform on AWS, the Anthropic-operated Claude platform on AWS, adds to its responses. It holds an AWS request ID. The header does not replace the Claude API's standard `request-id` header, the globally unique identifier for the request; both appear on the response, so a single call has two request IDs.